**Q: I inherited a bot that imports `HUMAN_PROMPT` from `anthropic`. Is there a renamed constant in 1.x that I can drop in?**

A rename won't fix it. `HUMAN_PROMPT` and `AI_PROMPT` belong to the legacy text-completion style built around `completions.create`, and that code does not work on the `anthropic` Python SDK 1.x, which removed long-deprecated surface. The fix is to rewrite those calls against the Messages API.

One part of the port isn't mechanical: choosing which model the rewritten calls use. That decision belongs to the project's owner, so if you are doing the migration for someone else, state clearly which model you put in and let them confirm or change it. While porting, don't carry over `temperature`, `top_p` or `top_k` as SDK arguments, because those also break on 1.x.